New hires on a product team take a long time to find their way around an inherited codebase, and they keep pulling senior engineers away with questions. Their manager, also behind on releases, asks whether companies using a coding agent saw either problem ease.

Both came up in the IDC Business Value Solution Brief for Claude Code, a study of four U.S. organizations sponsored by Anthropic. On software delivery, IDC reported faster feature development and an increase in releases per application per year with Claude Code. On onboarding, it reported that getting up to speed on legacy or unfamiliar code became faster, with fewer escalations. These findings came from IDC's interviews with engineering leaders in Q1 and early Q2 of 2026. The manager can request the full report through the form on Anthropic's December 3, 2026 article, "Understanding the business value of Claude Code."